A veterinarian who runs her clinic's social accounts likes the idea of Claude drafting posts, but one worry holds her back. She does not want an unfinished post appearing in public before she has seen it, and she wants to know how a long thread will actually look.

The Typefully listing on Claude's marketplace addresses both points. Typefully is a social media scheduler, and according to the listing every draft lands in Typefully "with a realistic preview of exactly how it will look live, ready for you to review, polish, and publish." On publishing, it states: "Nothing goes live immediately unless you explicitly confirm it." In practice she asks Claude for a draft, opens the preview in Typefully, fixes whatever she wants, and gives explicit confirmation only if she wants it out at once.